OpusClip follows the same methodology for every Claude Code workflow, Anthropic's case study reports. Each new use case starts with unstructured data, such as screenshots, CSVs, and text files dragged into Claude Code. Once the output is validated, the process is turned into a Claude Code skill, a folder of instructions, scripts, and resources, and uploaded to a shared GitHub repo. Because the skill includes the instructions, it teaches the process as it runs it.